**Email skeleton in oc-status**

The oc-status skill in Anthropic's litigation-legal plugin (anthropics/claude-for-legal) uses one skeleton for every status email to outside counsel, with four numbered items:

1. Status since the last update captured in the matter's `history.md`.
2. Upcoming deadlines, confirming the coverage plan and any dates to add.
3. Decisions pending that require outside counsel input.
4. Budget against the authorization in `matter.md`, with any variance to flag.

If no decisions are pending, item 3 is omitted and the list renumbered. A fifth item, a specific ask drawn from open questions in `matter.md`, appears only if material and relevant.